Reviewing a pull request that connects a ferry operator's timetable server to Claude Enterprise, an engineer wants to confirm that the ports, certificate paths and shutdown waits line up between containers. The reference Docker Compose configs for an MCP tunnel give values to compare against.

The proxy, in `config/mcp-proxy.yaml`, listens on port 8080 and serves its certificate from `/data`:

```yaml
listen_addr: ":8080"
shutdown_timeout: 30s
tls:
  cert_file: /data/tls.crt
  key_file: /data/tls.key
```

The tunnel client, in `config/tunnel-client.yaml`, reaches that listener by its Compose service name:

```yaml
proxy:
  url: http://mcp-proxy:8080
  allow_non_loopback: true
drain_timeout: 60s
```

Each wait is shorter than the matching `stop_grace_period` in `docker-compose.yaml`, which is 35s for `mcp-proxy` and 70s for `tunnel-client`. These values form a reference deployment, and adapting it to the organization's security requirements is the deploying team's responsibility.